Spotify's prototyping infrastructure gave employees a very simple way to build an end-to-end prototype across the company's mobile apps and backend, according to Chief Architect and VP of Engineering Niklas Gustavsson. He told Boris Cherny in Office Hours that it grew out of employee experiments. People, including non-engineers, had begun trying AI-built prototypes in Spotify's real apps, which he called "pretty complex beasts of code," and saw signs that they could do it. Spotify began building the infrastructure a few months before the interview.